"It generates nothing, so why does it cost money?" asks the developer of a theatre's box-office chat. Her service sends an empty-reply request to the Claude API each evening before ticket sales open, loading the seating plans and season programme ahead of time.

That call is a prompt cache pre-warm: a request with `max_tokens: 0` that processes the prompt and stores it up to the `cache_control` marker. Zero output tokens are billed. Storing the prompt is still a cache write, however, and the normal cache-write charge applies to the tokens counted in `cache_creation_input_tokens` in the `usage` block. She is paying a write cost now in exchange for lower time to first token (TTFT), the delay before a reply starts, on the next real request. The trade makes sense only if patrons notice that delay, the prompt is large and there is a moment before traffic.